Rafael, a game developer, lists what he wants from Claude Code: silently count something, reply to a command of his own, and adjust a piece of the interface. He can't tell whether those need different mechanisms.

All three fit one Claude Code mod (v2.1.287 or later), a plugin whose event handlers, called hooks, receive the mods API `$`, the event `e` and the next handler `next`. The example mod `first-mod` shows three patterns. To observe, a hook returns `next(e)` so things proceed as usual. To answer, it returns its own result and never calls `next`. To rewrite, it calls `next` with a modified copy of `e`.

```javascript
let calls = 0

export function register(on) {
  // Observe
  on('tool.call', async ($, e, next) => {
    calls += 1
    return next(e)
  })
  // Answer
  on('command.run', { command: 'tally' }, async () => {
    return { text: 'Claude has made ' + calls + ' tool calls since this mod loaded' }
  })
  // Rewrite
  on('ui.render', { component: 'Spinner' }, async ($, e, next) => {
    return next({ ...e, props: { ...e.props, suffix: ' · tool calls: ' + calls + '…' } })
  })
}
```

The `/tally` command itself is added separately with `$.command.register`.